Check the server values file before creating anything, if a Kubernetes install of self-hosted Claude Managed Agents must accept a Model Context Protocol (MCP) host certificate signed by your own authority. A ConfigMap may be configured there already, in which case the authority's certificate joins its `ca.pem`. With none configured, save the certificate as `ca.pem` and run:

```bash
kubectl -n cma-server create configmap cma-trusted-ca --from-file=ca.pem
```

The value to check, and to set to `cma-trusted-ca` in this second case, is `server.trustedCA.configMapName`.